**I've sat through plenty of AI intros and left with nothing but notes. Does AI Fluency for Scientists leave you with anything usable afterward?**

You come away with three things that you build yourself during AI Fluency for Scientists (beta) on Claude Academy. One is a workspace in which Claude already knows your research, which spares you from explaining it again. Another is an agent that looks for new papers in your field and sends you a report each week. The last is a benchmark of five tasks, which shows whether a newly released model does your work better.